**Missing Windows message loop**

A missing Windows message loop is, according to the Zoom plugin's Windows authentication guide, the most common reason that Zoom Windows SDK authentication waits forever without receiving a callback. The message loop is the code that processes Windows messages, which the guide marks as critical for SDK callbacks. Two other causes are listed for the same symptom: network or firewall blocking, and an invalid JWT (JSON Web Token) format.

```cpp
MSG msg;
while (PeekMessage(&msg, NULL, 0, 0, PM_REMOVE)) {
    TranslateMessage(&msg);
    DispatchMessage(&msg);
}
```